Accuracy rising from 71 percent to 93 percent is the demonstrated gain from selecting classification examples per query through similarity search on a vector database. Developers who route highly variable support tickets with Claude and want to apply this technique can find it laid out in detail at https://platform.claude.com/cookbook/capabilities-classification-guide, which is Anthropic's classification recipe.